**Advisor tool rejection and Claude Code's retry**

The advisor tool entry in `tools` can be rejected as an unrecognized tool type by an LLM gateway or by the upstream provider behind it. Claude Code then retries once without that entry and its `anthropic-beta` value, and later requests omit both. It recognizes the rejection by a `400` or `422` response whose message names the tool type after `Input tag`, such as `Input tag 'advisor_20260301'`. Before v2.1.280, Claude Code didn't retry this rejection.